**Before I upload a custom Agent Skill to the Claude API, what are the rules on layout and size?**

There are two structural checks.

The first is the location of `SKILL.md`. It must be either at the root of the upload or at the top of a single enclosing folder. Both `SKILL.md` and `financial_skill/SKILL.md` qualify, while a file buried two folders deep, such as `project/skills/SKILL.md`, does not.

The second is size. The whole upload has to come in under 30 MB, and that figure is measured uncompressed. Add up the files as they sit on disk, because a small zip archive can still expand past the limit.